At model scope, the `audit-xls` skill in the earnings-reviewer plugin of Anthropic's anthropics/financial-services repository runs three balance sheet tests. Total Assets must equal Total Liabilities + Equity in every period. Retained earnings (RE) must roll forward as Prior RE + Net Income − Dividends = Current RE. In an M&A model, goodwill and intangibles must flow from the acquisition assumptions. When the balance sheet doesn't balance, the skill tells Claude to quantify the gap per period and trace where it breaks, because nothing else matters until that is fixed.